Pleased with a little script that checks whether prompts are being cached, the developer of a karaoke venue's song-recommendation bot schedules it to run every minute, assuming that a test costs nothing.

The script is a cache probe: it sends one representative Claude API request twice and reads the usage meters to see whether prompt caching works. Those two requests are ordinary model calls, and they spend real tokens. The amounts appear in the probe's own printout of `input_tokens`, `cache_creation_input_tokens`, `cache_read_input_tokens` and `output_tokens`. Because the request is representative, it carries the bot's full-size prompt, song catalog included. The probe is a paid run that needs approval before it starts. It suits deliberate moments, such as before and after a caching change or after an edit to prompt assembly.